Rafael runs records management at an engineering consultancy. To get a fingerprint for each file attached to Claude chats, his script downloads the file and hashes it locally, which is slow for large drawings.

Get file metadata in the Claude Compliance API (`GET /v1/compliance/apps/chats/files/{claude_file_id}`) can give him a hash with no download. Its `md5` field is the lowercase hex MD5 of the file's preferred downloadable variant, as recorded at upload time:

```json
"md5": "5d41402abc4b2a76b9719d911017c592"
```

The field is null when no stored hash is available, so Rafael's script needs a branch for that case. If he later downloads a file from the sibling `/content` endpoint, that response sets a `Content-MD5` header computed over the exact served bytes, and the header is authoritative when the two disagree.